During testing of a server diagnostics bot, a developer prints the environment from inside its shell and sees her Anthropic API key. The shell picked it up from the Python process that calls Claude.

For Claude's bash tool (`bash_20250124`), the application starts the shell, so it can remove credentials at launch. Anthropic's reference session strips three variables so that commands requested by Claude do not inherit them: `ANTHROPIC_API_KEY`, `ANTHROPIC_AUTH_TOKEN` and `ANTHROPIC_IDENTITY_TOKEN`. It starts `/bin/bash` by way of `/usr/bin/env`, passing `-u` and the variable name once per variable:

```python
import subprocess

keys = ["ANTHROPIC_API_KEY", "ANTHROPIC_AUTH_TOKEN", "ANTHROPIC_IDENTITY_TOKEN"]
unset = [arg for key in keys for arg in ("-u", key)]
process = subprocess.Popen(
    ["/usr/bin/env", *unset, "/bin/bash"],
    stdin=subprocess.PIPE,
    stdout=subprocess.PIPE,
    stderr=subprocess.STDOUT,
    start_new_session=True,
    text=True,
)
```

Every command sent to this process runs without those three variables.